Anthropic MCP connector API: the part of the Claude API that links Claude to a remote MCP server. A remote MCP server is one that a company has deployed to offer remote access to services and tools through the MCP protocol. A developer who needs Claude to use another company's hosted tools connects to that company's server with this API. Two conditions apply beforehand: the server should be one the user trusts, and the user should have reviewed its security practices and terms.